**Q: Homebrew has both `claude-code` and `claude-code@latest`. What's the difference, and which should I pick?**

The two casks follow different release channels of Claude Code. `claude-code` tracks the stable release channel, which typically runs about a week behind and skips releases that have major regressions. `claude-code@latest` tracks the latest channel, which receives new versions as soon as they ship.

Choose `claude-code` if avoiding releases with major regressions matters more to you than a delay of about a week. Choose `claude-code@latest` if you want each version without that wait. Neither cask auto-updates, so you still run `brew upgrade claude-code` or `brew upgrade claude-code@latest`, whichever matches your installed cask.